**From what point does our key actually protect Claude data?**

*I'm drawing a rollout timeline and don't know whether to shade the months before setup as covered.*

Leave them unshaded. A key set up through customer-managed encryption keys (CMEK) protects only data written after the key takes effect, so anything written earlier is outside its protection. CMEK is the optional feature where you create a key in AWS KMS, Google Cloud KMS, or Azure Key Vault and Anthropic uses it to encrypt certain data at rest.

After that point, coverage is still limited to certain data. Your product, for example Claude Platform or Claude Enterprise, determines what your key encrypts and what remains under Anthropic's key.